A homework helper lets students drop whole worksheets into a running Claude chat, with each problem as its own content block. The developer intends to react after the fact: when reuse fails, tag some earlier block and expect savings straight away.

Tagging late helps only where a cache entry already exists within reach. In Claude prompt caching, entries are written solely at breakpoints (blocks marked with `cache_control`), and the lookback, a backward search over at most 20 positions per breakpoint, can match only what earlier requests wrote. Once the conversation carries the final breakpoint 20 or more blocks past the last write, that window misses it.

Plan for the jump instead. Include a second breakpoint nearer that position from the start of the conversation, so a write accumulates there before a large worksheet arrives. A request allows up to 4 breakpoints, which leaves room for it alongside the final-block marker.